**Q: Our team has its own planning routine. Can I swap it in for the built-in plan mode steps when using the TypeScript Agent SDK?**

Yes, through `planModeInstructions`, a string of custom workflow instructions for plan mode. When `permissionMode` is `'plan'`, your string replaces the default plan-mode workflow body.

```typescript
import { query } from "@anthropic-ai/claude-agent-sdk";

for await (const message of query({
  prompt: "Plan the database migration",
  options: {
    permissionMode: "plan",
    planModeInstructions: "List the affected files, then the steps, then the risks.",
  },
})) {
  console.log(message);
}
```

The replacement covers the workflow body only. The Claude Code CLI still adds its plan-mode preamble and a footer that tells Claude how to hand over the plan. The option defaults to `undefined`, which leaves the default workflow body in place.